An invented 48 hours that turns out to be 24 does more harm than an open question. On that reasoning, Claude is instructed never to guess a customer's contractual notification window: it should state that the window is unknown and ask where the customer's terms are kept. With a known window, it adds that period to `found_at` and heads the draft notice of the escape (a nonconforming part that reached a customer) with the result, a timestamp including its zone. The `ncr-writeup` skill of Anthropic's Claude for Manufacturing plugin names this value `notification_deadline`.